# Checklist: moving a Claude workload to a new organization or cloud account

A harness that replays Claude's `thinking` blocks is subject to the preserved-thinking *prefix check*, which tests whether the conversation before each block is unchanged. The `prefix_mismatch_behavior` field (`"error"` or `"drop_block"`) controls what happens on a mismatch. Go through these items before a move.

**1. Is the field set?** Its default varies by model and by surface. Left unset, a mismatch may merely be recorded as `thinking_mismatch_allowed`, while a later request receives a 400. Choose a value explicitly for production.

**2. Which model is in use?** Apart from Claude Opus 5.6, Claude Sonnet 5.6, Claude Fable 5.2, Claude Mythos 5.2 and Claude Mythos 5.1, a request with the field unset might or might not get the 400. A success in the old account predicts nothing about later requests, including those sent from the new organization or cloud account.

**3. Is the destination Bedrock or Vertex?** For models outside that list of five, the unset-field 400 applies to accounts and projects whose first use of Claude there was on or after August 31, 2026. Accounts and projects that started earlier might or might not get it. A team leaving an older Vertex project for one that first uses Claude after that date should therefore expect its history edits to fail.

**4. Does the harness edit history?** Edits that have passed unnoticed for months can begin returning 400s. Fix the edits, or set the field explicitly.

**5. Is monitoring in place?** Watch the entries or the 400s after cutover. The response carries `input_transformations` only with the `thinking-binding-controls-2026-08-01` beta. Without it, drops are silent, which is no evidence of a clean history.